# Spot the missing step: reading an accumulated Claude message too early (Java)

This puzzle uses the Anthropic Java SDK's asynchronous streaming. The program should print generated text as it arrives and then store the finished `Message`. A `MessageAccumulator` (package `com.anthropic.helpers`) records the events, and `IO.print` is JDK 25 console output. One step is absent.

```java
MessageAccumulator messageAccumulator = MessageAccumulator.create();

client.async().messages()
    .createStreaming(createParams)
    .subscribe(event -> messageAccumulator.accumulate(event).contentBlockDelta().stream()
        .flatMap(deltaEvent -> deltaEvent.delta().text().stream())
        .forEach(textDelta -> IO.print(textDelta.text())));

Message message = messageAccumulator.message();
```

**What is already right.** The result of `accumulate(event)` feeds straight into text extraction. `contentBlockDelta().stream()` selects content block deltas, `deltaEvent.delta().text().stream()` selects their text deltas, and `textDelta.text()` supplies the string to print. A synchronous pipeline does the same with `.flatMap(event -> event.contentBlockDelta().stream())` as its first narrowing stage.

**Answer.** Nothing waits for the stream to end, and `message()` belongs after the stream. The working pattern joins first:

```java
client.async().messages()
    .createStreaming(createParams)
    .subscribe(event -> messageAccumulator.accumulate(event).contentBlockDelta().stream()
        .flatMap(deltaEvent -> deltaEvent.delta().text().stream())
        .forEach(textDelta -> IO.print(textDelta.text())))
    .onCompleteFuture()
    .join();

Message message = messageAccumulator.message();
```

The `Message` obtained here is similar to the one that the non-streaming API would have returned. Code that needs a `BetaMessage` swaps in `BetaMessageAccumulator` and keeps the same steps.

**Bonus question: how can code tell a finished stream from a failed one?** It can attach `whenComplete((unused, error) -> ...)` to `onCompleteFuture()` and check `error != null`. It can also subscribe with an `AsyncStreamResponse.Handler`, override `onComplete(Optional<Throwable> error)` and check `error.isPresent()`.